`cache_control` sets a prompt caching breakpoint on a tool definition in a Claude API request, and it has one restriction when the tool search tool is in use. Tool search loads deferred tools, those with `defer_loading: true`, only after Claude finds them. A deferred tool cannot also carry `cache_control`, and the API rejects the combination with a 400 error. The breakpoint belongs on a tool that is not deferred. This definition, for instance, must not have `cache_control` added to it:

```json
{
  "name": "my_tool",
  "description": "Full description here",
  "input_schema": {
    "type": "object"
  },
  "defer_loading": true
}
```